Every Friday a volunteer writes the newsletter for an amateur cycling club, and this week he asked Claude to recap a professional race that ended two days ago. The reply seemed muddled, with names and results that did not match what he had watched.

Recent happenings are a known weak spot. In some subject areas, Claude might not have been trained on the most up-to-date information, and it may get confused when prompted about current events. This is one form of hallucination, meaning a response from Claude that is incorrect or misleading even though it may look right. The volunteer should confirm the results somewhere other than Claude before sending the newsletter. If he works with Claude's web search results, he should also review the sources that Claude cites, since the original websites may contain details that Claude's summary left out.